Cox Communications lets employees build freely with Claude Code as long as they stay within guardrails the company provides. Head of AI Eric Pace said Cox has visibility into everything they are doing because it proxies all the calls through its own gateway. On choosing a tool, Pace said: "If you're comfortable in an IDE, use Claude Code; if not, Cowork will get you there." An IDE is an integrated development environment, and Cowork offers agentic capabilities for non-technical knowledge work.